Under 100ms is the time allowed for a search to return relevant results in the project management app that Anthropic's re:Invent 2025 coding agent demo was given to build. Several requirements sit beside that number: no data lost under normal operation, data stored in DynamoDB through the API, valid exports that import back correctly, JQL-like filter queries, and keyboard shortcuts everywhere. Projects, issues, sprints, labels and components need full create, read, update and delete support, the board and backlog need smooth dragging, and sprints need proper create, start and complete transitions. Together these form the functionality success criteria in `prompts/canopy/BUILD_PLAN.md`, the Canopy build plan.